**Finding sponsor tiers and managing exhibitors for a Zoom event**

An event's sponsor tiers are listed by the operation `ListSponsorTiers`:

```
GET /zoom_events/events/{eventId}/sponsor_tiers
```

Exhibitors are handled on two other paths. At `/zoom_events/events/{eventId}/exhibitors`, POST creates one (`createExhibitor`) and GET lists them (`getExhibitors`). At `/zoom_events/events/{eventId}/exhibitors/{exhibitorId}`, DELETE removes an exhibitor (`deleteExhibitor`), GET reads it (`getExhibitorInfo`) and PATCH updates it (`updateExhibitor`). All six calls, sponsor tiers included, fall under the Exhibitors tag of the Zoom Events API in the Zoom plugin of Anthropic's `knowledge-work-plugins` repository.